Answering only from medically reviewed content, and admitting it when no answer is available, are the two defining rules of Sage, a public AI epilepsy assistant that runs on Claude. It tells the person asking that it doesn't have an answer rather than offering a guess. The reviewed material belongs to the organization behind Sage, a nonprofit working for people with epilepsy throughout the United States so that no one faces epilepsy alone: the Epilepsy Foundation.